Refused uploads and hidden download paths are the default behavior of `browser_toolset_20260801`, the beta browser toolset in the Anthropic TypeScript SDK, when no file rules have been supplied. Those rules come as an object of type `BetaFilePolicy`, and `BetaNodeFilePolicy` is one such policy. If the policy throws, the call does not go ahead. The constructor option that carries it is `filePolicy`.